A runner asks a marathon's race-day assistant where to drop a bag, and the quoted evidence under the answer is the entire participant guide. The developer considered trimming quotes afterward with string matching.

The guide was sent as one text block inside a `search_result`, the Claude API content type for citable developer text. Content combined into a single block means every citation returns the full text. Breaking long content into logical text blocks gives Claude finer citation boundaries:

```json
{
  "type": "search_result",
  "source": "https://example.com/race-guide",
  "title": "Marathon Participant Guide",
  "content": [
    { "type": "text", "text": "Bib pickup: Friday at the expo hall." },
    { "type": "text", "text": "Bag drop: trucks beside the start corrals." },
    { "type": "text", "text": "Aid stations: every two miles." }
  ],
  "citations": { "enabled": true }
}
```

A Messages API citation of the bag drop block has `start_block_index` 1 and `end_block_index` 2, and its `cited_text` contains exactly that block's text.